Error handling in Go programs that call the Claude API had new codes to cover after three December 2026 releases of the Anthropic Go SDK. For message creation, 2.26.0 (2026-12-21) brought `cmek_not_approved`. Three codes date from 2.25.0 (2026-12-18): `schema_compilation_rate_limit_exceeded`, `organization_media_urls_disabled` and `organization_mcp_servers_disabled`. The earliest of the group, from 2.22.0 (2026-12-14), was `mcp_server_name_invalid`.